**Can Claude stop calling my tool once it finds what it needs?**

*I have a health check tool and three endpoints. I only need one healthy endpoint. Will Claude always check all three?*

Not necessarily. With programmatic tool calling on the Claude API, Claude writes code that calls your tools from a code execution container (tool version `code_execution_20260120` or later). That code can quit as soon as the success condition is met:

```python
endpoints = ["us-east", "eu-west", "apac"]
for endpoint in endpoints:
    status = await check_health({"endpoint": endpoint})
    if status == "healthy":
        print(f"Found healthy endpoint: {endpoint}")
        break  # Stop early, don't check remaining
```

If `us-east` returns `"healthy"`, the `break` ends the loop, and `check_health` is never called for `eu-west` or `apac`.